# Exercises: Token Limits for Claude Fable 5 and the Current Lineup

**Exercise 1.** A log export holds 2 million Unicode characters. Does it fit in Claude Fable 5's context window?

*Answer.* Yes. The window is 1M tokens, about 2.5M Unicode characters or 555k words on the current tokenizer, so the export takes roughly 800k tokens.

**Exercise 2.** An old planning note says 1M tokens holds 750k words. Is it usable?

*Answer.* Only for models that came before the current tokenizer, which Claude Opus 4.7 introduced. For Claude Fable 5, plan on 555k words. The companion figure, 200k tokens for roughly 150k words, works out to the same ratio as the 750k estimate.

**Exercise 3.** One response must run to 200k tokens. Can Claude Fable 5 produce it?

*Answer.* Its max output is 128K tokens, the synchronous Messages API limit. The Message Batches API permits up to 300k output tokens with the `output-300k-2026-03-24` beta header for these models: Claude Haiku 5.5, Sonnet 4.6, Sonnet 5, Sonnet 5.5, Opus 4.6, Opus 4.7, Opus 4.8, Opus 5 and Opus 5.5. Fable 5 is absent from that group.

**Exercise 4.** Which of Claude Opus 5.6, Sonnet 5.6 and Haiku 5.5 gives up context or synchronous output in return for a lower price than Fable 5's $10 / $50?

*Answer.* None does, since each has 1M context and 128K max output. Per million input / output tokens, Opus 5.6 costs $4 / $20, Sonnet 5.6 costs $2 / $10 and Haiku 5.5 starts from $0.10 / $0.50. All three also know later events than Fable 5 (January 2026), with cutoffs of October 2026 for Opus 5.6 and Sonnet 5.6 and June 2026 for Haiku 5.5.